**Our Slack workflow posts into a channel and Claude never answers it. Does it ignore bots completely?**

No. Claude Tag reads messages from other Slack apps, integrations, Slack workflows, and bots as channel context, and it replies only when the message includes `@Claude`. Add that mention to the workflow's message, and a top-level post gets a reply in a thread beneath it.

A bot's mention still goes unanswered in two cases:

- The channel's **Respond automatically** setting is off.
- The channel is a Slack Connect channel, shared with another company. There, Claude reads what apps, bots, and workflows post as context but doesn't reply to them.

In both cases, an @-mention from a person does reach Claude.